A sports agency's contract tool tells agents things like "the club may end the deal after an injury." The agency's lawyer then searches the whole player contract to find where that came from, and she has begun ignoring the tool altogether. The developer's stopgap is a link to the full file beside each summary.

Claude can be prompted to include accurate citations for all the legal points a summary refers to. The change belongs in the prompt: the developer instructs Claude to cite each legal point it mentions, so that a statement about termination arrives together with its reference.

With citations in place, it is easier for a legal professional to review the summarized information and verify it. In legal summaries, proper attribution and citation are crucial for credibility and for compliance with legal standards.